A 400 error right after you rewrite an earlier message, the system prompt or the tools in a Claude tool runner loop can come from invalidated thinking blocks. Not having requested thinking doesn't rule this cause out. It affects models with preserved thinking, where such an edit makes the later thinking blocks invalid. Avoid changing content that the beta tool runner has already sent.